**`mcp-client-2026-11-21` and images in MCP tool results (PHP)**

`mcp-client-2026-11-21` is the beta header value to send, in place of earlier MCP beta headers, for images in MCP (Model Context Protocol) tool results. The Anthropic PHP SDK added this feature in version 1.23.0, dated 2026-12-18. In the beta types, each item of `mcp_tool_result` content became either a text block or an image block. Code that assumes every item is text needs to check each item's type.